Printing the size and hash of each file in a Claude Managed Agents memory store (public beta) needs one check first, because a listing can also hold directory-like entries that have a path and nothing more. Files carry `content_size_bytes` and `content_sha256`; the directory-like `"memory_prefix"` entries do not. The `type` field tells them apart, as this Python SDK loop shows:

```python
for m in client.beta.memory_stores.memories.list(store.id, path_prefix="/"):
    if m.type == "memory":
        print(m.path, m.content_size_bytes, m.content_sha256)
    else:
        print(m.path)
```